**Q: Why would the Foundry hosting option matter for `role: "system"` messages inside a conversation? Foundry is Foundry.**

The two hosting options have different model lists for mid-conversation system messages, which are system instructions appended to `messages` in the Messages API. Microsoft Foundry (hosted on Azure) supports Claude Opus 5.5, Claude Opus 5, Claude Opus 4.8, Claude Sonnet 5.6, Claude Sonnet 5.5 and Claude Haiku 5.5.

Microsoft Foundry (hosted on Anthropic) supports those six and seven more: Claude Fable 5.2, Claude Fable 5.1, Claude Fable 5, Claude Mythos 5.2, Claude Mythos 5.1, Claude Mythos 5 and Claude Opus 5.6. To use the feature on Foundry with a Claude Fable model, a Claude Mythos model or Claude Opus 5.6, you need the Anthropic-hosted option.